**Why do my MCP tools wait for approval when the other tools don't?**

*I made an agent through the Claude API and never configured any permissions. The agent toolset calls go straight through, but every MCP call sits there waiting for me. Is this a bug?*

It's the default behavior. In the Claude Managed Agents API (beta), each tool has a permission policy that controls whether its calls can run, and the default depends on the kind of tool. The agent toolset and custom tools default to `always_allow`, meaning calls run without a check. MCP toolsets default to `always_ask`, meaning each call waits for your approval. To change that, set `default_config.permission_policy` on the `mcp_toolset` entry. Amazon Bedrock uses different defaults for agent and MCP toolsets.